# Self-test: SDK message thread helper

These questions concern the helper that Anthropic's SDKs provide for message threads, a beta (header `message-threads-2026-08-12`) in which the Claude Messages API keeps the conversation and each turn uploads only what is new.

**1. On turn four, an app wants a different JSON output format. Can the thread switch?**
No. The format is fixed when the helper is created, and later turns can't alter it.

**2. How does each SDK deliver the parsed result?**
- Python, TypeScript: `thread.parse(...)`.
- C#: a helper built by `client.Beta.Messages.Thread<T>(...)`.
- Java: `thread(...)` combined with `outputConfig(MyClass.class)`.
- Go: `Send` fills the struct referenced by `Params.OutputConfig.Format.Schema`.
- PHP: `send()` puts `parsed` on text blocks if `outputConfig` names a model class.
- Ruby: `output_config: {format: MyModel}` goes to `thread(...)`, and `reply.parsed_output` holds the value.

**3. A TypeScript client quits reading a stream halfway. What must it do?**
End the stream by leaving the loop or calling `abort()`, so the thread can take another turn. Reading to the end is preferable, since the helper records the response at `message_stop`. Python exits its `with` block, Go calls `Close`, Java, Ruby and PHP call `close()`, and C# disposes of the enumerator.

**4. Does the beta tool runner use a thread if none was requested?**
Yes, that is its default. Python opts out with `tool_runner(..., thread=False)`, TypeScript with `toolRunner({ ..., thread: false })`, and Go with `BetaToolRunnerParams{DisableThread: true}`.

**5. Are old `cache_control` breakpoints removed when a thread starts from `thread.params`?**
They aren't. Every message is sent as given, so staying at 4 breakpoints or fewer is your job. A replay or a fork's first turn does drop the breakpoints of earlier turns.